Before removing a tunnel or reacting to its compromise, an operator should check which product the tunnel belongs to, because the procedures differ. The stop, archive and credential-cleanup steps written for MCP tunnels on Claude Platform (research preview) apply to that platform. Dedicated instructions for removal, for compromise response and for tracking expiry dates exist separately for MCP tunnels in Claude Enterprise.